# Worked example: a 403 while updating an API key

An administrator's script sends a Claude API request to update one of the organization's API keys. The response has HTTP status 403, and its details object reads:

```json
{ "error_code": "api_key_requester_unconfirmed" }
```

**What happened.** The API could not confirm that the request came from the administrator's organization, so it refused the change to the key. Because the operation was an update, the key did not change.

**Looking at the key.** The script can fetch the key's information by ID:

```
GET /v1/organizations/api_keys/{api_key_id}
```

This is an Admin API endpoint meant for programmatic key management, so the call needs an Admin API key. It never returns the secret value of the key. People who want to view or create their own keys do that on the API keys page of the Claude Console.

**Recovering.** Sending the same update again is safe, so the script resends it. If the error continues, the administrator contacts Anthropic support and supplies the `request_id` from the failed response.

**If the operation had been different.** The same error leaves other states behind in two other cases. Had the script been archiving a service account, the account would be archived while some of its API keys were not. Had it been removing a user, that user would remain a member, but might be signed out and might have some API keys turned off. Repeating the same request is safe in those cases too.